One standing desk model earns 55% of a furniture workshop's revenue, and the owner is unsure whether his sales chart reflects the whole business. The growth-pulse skill in Anthropic's small-business plugin checks product concentration, the share of revenue earned by the top product.

The defaults are green when the top product is under 30% of revenue, yellow at 30% to 50%, and red above 50%. In the red case the skill tells Claude to name the product, and its thresholds file gives the reason: "the whole trend is really that one product." At 55%, the workshop is red, so the report should identify the standing desk by name. These percentages are small-business defaults, and the file says they should be tuned to the owner's actual targets.